The error text `The block is bound to a different conversation` comes with a 400 status on Claude Fable 5.2 and Claude Mythos 5.2. It reports a failed prefix check, the Claude API's test of whether anything ahead of a thinking block has changed since the model produced that block. To diagnose it, compare the failing request with earlier requests in the conversation, looking at the `system` prompt, the `tools`, and each earlier message.